The Linear × Claude Managed Agents example left anthropics/claude-cookbooks for anthropics/claude-quickstarts because of its format. It is a runnable app rather than a notebook. The README left behind in claude-cookbooks gives the rule: "runnable apps belong in claude-quickstarts", and claude-cookbooks "keeps the notebook demos." Claude Managed Agents, the platform that the example builds on, is Anthropic's hosted runtime for stateful, tool-using agents.